The head of learning at an engineering consultancy asks Rahul, a business analyst, how much staff are actually using the company's Anthropic organization, both day by day and person by person. So far he has relied on a voluntary survey that few people answer.

Organization analytics in the Anthropic Python SDK offers a list method for each view. For the overall picture, `client.organization.analytics.summaries.list(**params)` sends GET /v1/organizations/analytics/summaries and returns `SyncPageCursor[AnalyticsSingleDayActivitySummary]`. For activity by user, `client.organization.analytics.users.list(**params)` sends GET /v1/organizations/analytics/users and returns `SyncPageCursor[AnalyticsUserActivity]`. The second method is distinct from `client.organization.users.list`, which returns `OrganizationUser` records and not activity.

```python
# client is the SDK client; the params dicts hold each request's parameters
summaries = client.organization.analytics.summaries.list(**summary_params)
activity = client.organization.analytics.users.list(**user_params)
```